Tier 2 of the task audit in the eval-audit-and-sweep skill, from Anthropic's `anthropics/cwc-workshops` repository, is a stratified sample for a close read. Claude draws roughly twenty to fifty tasks from the eval, stratified across category or difficulty labels if those exist and uniformly at random otherwise. The per-task checks are applied to that sample, not to the full set. Claude also recommends that the user read a handful of tasks, since a second pair of human eyes on raw tasks catches things no checklist does.